A director of engineering at a regional insurer has a long list of aging applications and funding to rework only a few of them. She needs a way to decide which ones are worth the effort, and she has to show the executive team that the chosen projects serve the company's business goals.

Anthropic publishes a guide on claude.com aimed at this question: The Code Modernization Playbook, written for IT and engineering organizations. According to its own description, the playbook delivers "actionable strategies for identifying high-ROI modernization opportunities that align with strategic business objectives." ROI means return on investment, so the stated aim covers both halves of her problem: finding the upgrades that pay back well and tying them to business strategy.

She can read it at https://claude.com/resources/guides/the-code-modernization-playbook, where it is listed as a 34-minute read.